An app that reads and writes mail in every mailbox of a Zoom account, and also handles account-level settings, needs the classic OAuth scope `mail:write:admin`. When the app only reads and writes the user's own mailbox content, the narrower permission is `mail:write`. Both scopes appear under the Mail category of the classic-scopes reference that ships with the Zoom plugin in the anthropics/knowledge-work-plugins repository.